**`memory_store` in the Claude API**

A `memory_store` is a named container for agent memories in the Claude API, and each one is scoped to a workspace. Its ID has the form `memstore_...`. In beta responses such as the one from Archive a Memory Store, it is represented by a `BetaManagedAgentsMemoryStore` object whose `type` field reads `"memory_store"`. A store attached to a session through `resources[]` is mounted as a directory that the agent reads and writes.